**Is Claude mainly a coding model, or is it good at other things too?**

*My team only knows Claude as a coding assistant. I need something that can also work through long documents in several languages and look at images. Wrong tool?*

Coding is only one item on the list. Anthropic names six areas where current Claude models excel: reasoning, coding, multilingual tasks, long-context handling, honesty, and image processing. Three of those match your workload directly.

The latest lineup is Claude Fable 5.2, Claude Opus 5.6, Claude Sonnet 5.6 and Claude Haiku 5.5. All four accept text and images as input, return text, and support multiple languages and tool use. Each has a context window of 1M tokens, which helps with long documents. If you are unsure which one to pick, Claude Opus 5.6 is the suggested starting point for most workloads.